**I want to schedule a nightly job that pulls yesterday's active users from the Claude Enterprise Analytics API. Is midnight UTC a good time?**

Midnight is too early. The engagement and adoption endpoints, which cover user activity, summaries, projects, skills, and connectors, each return a snapshot of one day for the date you ask for. A given day typically becomes available at about 13:00–13:30 UTC on the next day, which is a 1-day lag. Before that point, the newest day you can get is usually 2 days before the current UTC date. For example, at 08:00 UTC on March 10 you can usually fetch March 8, and March 9 typically arrives around 13:00–13:30 UTC. Run the job after that window, and treat the time as typical, not guaranteed.